**Q: Which regulations does option (1) of the compliance statement in the NIH/FDA protocol template cite?**

In the NIH/FDA clinical trial protocol template included with Anthropic's clinical-trial-protocol skill, the first example statement says the trial will be carried out in accordance with International Conference on Harmonisation Good Clinical Practice (ICH GCP) and the US Code of Federal Regulations (CFR) applicable to clinical studies. It names 45 CFR Part 46, 21 CFR Part 50, 21 CFR Part 56, 21 CFR Part 312, and/or 21 CFR Part 812. The same statement addresses training: NIH-funded investigators and clinical trial site staff who are responsible for the conduct, management or oversight of NIH-funded clinical trials have completed Human Subjects Protection and ICH GCP Training.